An "edit message" button lets a user reword a question from several turns ago. If the application then resends the altered history to Claude Haiku 5.5 along with its thinking blocks, those blocks are invalidated, because changing earlier turns has that effect on this model. An application that returns thinking blocks in follow-up requests avoids the problem by keeping the conversation append-only.